**The packages of the Anthropic C# SDK**

Anthropic's C# SDK is developed in the `anthropics/anthropic-sdk-csharp` repository. That repository is a workspace, meaning that one repository holds several packages, each with its own name. There are seven of them: `Anthropic`, `Anthropic.Bedrock`, `Anthropic.Foundry`, `Anthropic.Vertex`, `Anthropic.Aws`, `Anthropic.GoogleCloud` and `Anthropic.Mcp`.

The seven names sort into three kinds.

The first kind has one member. The package called simply `Anthropic`, with no suffix after the name, is the core Anthropic SDK. Because every other package name also begins with "Anthropic", the bare name is easy to read as a label for the whole family, but in this workspace it identifies one specific package.

Provider packages make up the second kind. Each carries the name of its provider after the dot. `Anthropic.Foundry`, for instance, is the Foundry provider, so a C# developer looking for the SDK's Foundry package finds it under that name. Five of the seven packages are providers.

The third kind is again a single package. `Anthropic.Mcp` provides helpers for MCP, an open standard. Its suffix names that standard and not a provider, so it belongs in neither of the other two groups.

A reader who meets an unfamiliar project that references `Anthropic`, `Anthropic.Foundry` and `Anthropic.Mcp` can therefore identify one package of each kind: the core SDK, the Foundry provider and the MCP helpers.